Pools, timeouts, and patterns are parts of a MongoDB client's connection configuration that can be tuned. For developers who want help optimizing them, whichever supported driver language their code is written in, the MongoDB Atlas (Managed MCP) plugin for Claude includes a dedicated skill. Among the plugin's eight skills, it is the one called `mongodb-connection`.